**Q: Once the analysis is finished, what is Claude Science supposed to help me end up with?**

Anthropic's Claude Science product guide calls this last lifecycle stage "Polish and publish" and says it is where results become defensible outputs. It names three such outputs: figures with provenance, methods sections that match the code, and manuscripts edited in place. Provenance here means a record of where an output came from. "Polish and publish" follows the "Discover and plan" and "Analyze" stages, and the tasks the guide lists for Claude Science under it include figure iteration, methods-section drafting, manuscript drafting and editing, and progress reports.